**Comparison: statement tools and ownership tools in Financial Datasets**

The Financial Datasets plugin for Claude is meant for researching companies and markets. Its Claude marketplace listing describes real-time and historical prices, primary-source SEC filings, financial statements and metrics, earnings, operating KPIs (key performance indicators), news, insider and institutional ownership, index fund holdings, interest rates, and stock screening. Two groups of its tools suit two different research questions: how a company's finances look, and who holds its shares.

| | Statements and metrics | Ownership |
|---|---|---|
| Number of tools | Six | Seven |
| Matching items in the listing's description | Financial statements and metrics | Insider and institutional ownership; index fund holdings |
| Tool names | `get_balance_sheet`, `get_income_statement`, `get_cash_flow_statement`, `get_segmented_financials`, `get_financial_metrics`, `get_financial_metrics_snapshot` | `get_beneficial_owners`, `get_beneficial_ownership`, `get_insider_ownership`, `get_insider_trades`, `get_institutional_holdings`, `get_institutional_investors`, `get_index_fund` |

The first group is organized largely by document. The balance sheet, the income statement and the cash flow statement each have a tool, and three more tools are named for segmented financials, financial metrics and a snapshot of financial metrics.

Names in the second group follow the type of holder, and most come in pairs. Beneficial holders have `get_beneficial_owners` and `get_beneficial_ownership`, two distinct tools whose names differ only in the ending. Insiders, the people within a company such as its officers and directors, have `get_insider_ownership` and `get_insider_trades`. Institutions, meaning investing organizations, have `get_institutional_holdings` and `get_institutional_investors`. Only `get_index_fund` has no partner.